The owner of a small restaurant group is opening a second location and needs a head chef. He keeps hiring in Manatal and wants to know whether, from Claude, he can set up the vacancy, pull it up later, and look at how applicants have been paired with it.

Four tools in the Manatal plugin for Claude concern jobs and matching. A tool here is one of the named operations shown on the plugin's Claude marketplace listing. `create_job` is for setting up a job and `get_job` is for retrieving one. On the matching side there are `get_match` and `list_match_stages`. These correspond to what the listing says the plugin does: create and review jobs, and match candidates to open roles. The owner makes his requests in plain language, starting with the head chef job.